**Following a Desktop or Cowork user through an email change**

When someone's email address changes, a telemetry query needs an identifier that does not change with it. The identity provider's `sub` claim, the subject it issues for each user, has that property. With the Claude apps gateway server on Claude Code v2.1.274 or later, telemetry from gateway-signed-in Claude Desktop and Cowork sessions includes that claim. It is exported under the attribute name `enduser.sub`.